`firm-associate` is one of three roles in the `cold-start-interview` skill of the litigation-legal plugin (anthropics/claude-for-legal on GitHub). For this role the skill writes what it calls a firm-world practice profile, covering case theory, the pivot fact (the fact the case turns on), partner review, and the seed brief (a prior brief written in the firm's house style). It leaves out the reserve, board-memo and ASC 450 sections, and it also leaves out the solo fee and retainer sections.